**`credentials().update` with an OAuth `auth` value**

`credentials().update` rotates an existing MCP OAuth credential in place, for example after a token refresh. It belongs to the beta vault API of Claude Managed Agents in the Anthropic Java SDK, where vaults store MCP server credentials. Its `auth` is a `BetaManagedAgentsMcpOAuthUpdateParams` with the new access token and expiry. The new refresh token is nested inside it in a `BetaManagedAgentsMcpOAuthRefreshUpdateParams`.

```java
client.beta().vaults().credentials().update(credential.id(),
    CredentialUpdateParams.builder()
        .vaultId(vault.id())
        .auth(BetaManagedAgentsMcpOAuthUpdateParams.builder()
            .accessToken("xoxp-new-...")
            .expiresAt(OffsetDateTime.parse("2026-05-15T00:00:00Z"))
            .refresh(BetaManagedAgentsMcpOAuthRefreshUpdateParams.builder()
                .refreshToken("xoxe-1-new-...")
                .build())
            .build())
        .build());
```